The four Claude add-ins for Microsoft 365, covering Excel, PowerPoint, Word and Outlook, can be reached by organizations in two ways. One is to access all four with a Claude account. The other is to route traffic through the organization's existing LLM (large language model) gateway to Claude models running on Amazon Bedrock, Google Cloud's Vertex AI or Microsoft Foundry.